**Rejected fix attempts in the Claude Security plugin**

The Claude Security plugin for Claude Code does not keep a fix attempt that was rejected. Neither the attempt's working tree nor its raw diff survives the run. The note written for the declined finding carries what blocked the attempt and its diffstat instead. The working record, `patches.json`, has no field that names a scratch directory or a saved diff, because the whole working ground is removed once the products are written.